`hosting/modal/teardown.py` is the script that tears down the Modal deployment of the research agent in Anthropic's claude-cookbooks repository. It does two things: it stops the sandboxes, and it removes the volume. The cookbook gives the purpose as avoiding being billed for idle resources. The command is:

```bash
python hosting/modal/teardown.py
```